`starting_at` and `ending_at` are the query parameters that set the time range of a report from the legacy Usage and Cost API's usage endpoint on Claude Platform. This cURL request covers 7 days of daily usage and sends the Admin API key in the `x-api-key` header:

```bash
curl "https://api.anthropic.com/v1/organizations/usage_report/messages?\
starting_at=2025-01-08T00:00:00Z&\
ending_at=2025-01-15T00:00:00Z&\
bucket_width=1d" \
  -H "anthropic-version: 2026-10-21" \
  -H "x-api-key: $ANTHROPIC_ADMIN_KEY"
```

The legacy API is supported for Claude Console organizations. For new integrations, Anthropic points developers to the Usage and Cost Analytics API, which is in beta.